**Filename for the Task 2 model?**

Task 2 (Financial Modeling) of the initiating-coverage skill, in Anthropic's anthropics/financial-services repository, tells Claude to save the Excel financial model with the company name first, then `Financial_Model`, then the date, joined by underscores and ending in `.xlsx`. The convention is:

```
[Company]_Financial_Model_[Date].xlsx
```

The skill illustrates the pattern with an example that uses Tesla as the company and 2024-10-27 as the date:

```
Tesla_Financial_Model_2024-10-27.xlsx
```